**Defining `WIN32` in `.vcxproj` or CMake**

`PreprocessorDefinitions` in a Visual Studio `.vcxproj` file and `target_compile_definitions` in CMake are the two places where the Zoom plugin's build-errors guide (Anthropic's knowledge-work-plugins repository) sets the `WIN32` symbol for a Zoom Windows SDK project. The Visual Studio example lists `WIN32` alongside `_DEBUG`, `_CONSOLE` and `%(PreprocessorDefinitions)`. The CMake example adds `WIN32` as a `PRIVATE` definition on a target named `YourTarget`.

```xml
<PreprocessorDefinitions>WIN32;_DEBUG;_CONSOLE;%(PreprocessorDefinitions)</PreprocessorDefinitions>
```

```cmake
target_compile_definitions(YourTarget PRIVATE WIN32)
```